The executive-briefing skill in Anthropic's claude-agent-sdk-demos repository has appendix guidelines for material too detailed for its one-page briefing. Claude is told to create a separate appendix file for detailed information. That file holds five kinds of content: the full methodology, complete data tables, source documentation, technical details and extended analysis.